# Late changes to an MCP specification release

A new feature or a substantial redesign that comes up two months before a Model Context Protocol (MCP) specification release has to wait for a later cycle. A bug fix, a bit of polish or a clarification can still be merged at that time, provided it stays inside the scope already fixed for the release. This rule governs the period that starts at soft freeze (2.5 months before release) and ends at hard freeze (1 month before release).